Three hundred restaurant menus need allergen tagging, and a food-delivery company's lead agent works through them in waves: start a group of helpers, wait for them, start the next group. The developer has even written instructions for how to split the waves.

The waves come from a limit in Claude Managed Agents (beta). A roster, the list of agents a coordinator delegates to, works in session threads, and a session holds 25 child threads at once, so a bigger job has to run in batches. A dynamic workflow run avoids this: when a job has more pieces than the roster can run at once, the run finishes them without batching, with many agents working in phases in the background.

Set `multiagent` to `{"type": "multiagent_20261001", "workflows": {"type": "enabled"}}` (not accepted on Amazon Bedrock), add a `system` prompt line saying when to start a run, and give the session a budget.